The `service_tier` field inside a Claude Messages API response's `usage` object names the tier Anthropic assigned to the request. A value of `"priority"` indicates Priority Tier, the legacy prioritized tier that needs an existing capacity commitment. In the Anthropic Python SDK, the field is the attribute `message.usage.service_tier`:

```python
client = anthropic.Anthropic()

message = client.messages.create(
    model="claude-opus-4-8",
    max_tokens=1024,
    messages=[{"role": "user", "content": "Hello, Claude!"}],
    service_tier="auto",
)
print(message.usage.service_tier)
```

The request argument states which tiers are allowed; the response field states which one was assigned.